**How broad is each entry in `deniedModels`?**

*New admin here, on Claude Desktop on third-party (3P). If I write `claude-opus-5`, does that block only one model?*

No, it is wider than that. How much an entry in `deniedModels` (Claude Desktop 20.10192.0 or later) turns off depends on its form:

* A family name, meaning `opus`, `sonnet`, `haiku`, or `fable`, turns off the whole family, later models included.
* An ID with only the main version, like your `claude-opus-5`, turns off every 5.x version in that family.
* An ID with a full version, such as `claude-opus-5-5`, turns off that one version, whatever date or provider prefix its ID carries.

To block a single release, use the full-version form.